**I only want one email to my list, nothing fancy. Will outreach-composer use Mailchimp's campaign planner for that, and pull my subscribers from there?**

It won't use the planner, and it won't count on the subscriber list. According to the outreach-composer skill in Anthropic's small-business plugin, Mailchimp's campaign planner refuses single campaigns and only produces multi-channel plans: email plus SMS plus social. The skill therefore has Claude write a one-off email itself, in the owner's voice, and save it to Mailchimp as content. Claude is told not to route a single message through the planner and not to report a refusal as a failure.

As for recipients, Claude is to treat the Mailchimp audience list as unavailable unless a call actually returns it. The recipient list is built from the CRM or from the owner's own file.